**Rerunning an edited workflow without resending its script**

Changing a workflow and running it again in the TypeScript Agent SDK doesn't require transmitting the whole script a second time. The script for a run is persisted to a file. Edit that file, then hand its location back to the `Workflow` tool under the name `scriptPath`. The location comes from the field of the same name, `scriptPath`, in the `WorkflowOutput` of the earlier run, where it is optional.

```typescript
function fileToEdit(output: WorkflowOutput): string | undefined {
  return output.scriptPath;
}
```